**Thinking block clearing needs thinking to be on**

Thinking block clearing is configured through the `context_management` field of a Claude API request, and it returns a 400 error when thinking is off. Thinking can be off because the request sends `{"type": "disabled"}` to a model that accepts it, such as Claude Sonnet 5. It's also off when the `thinking` field is missing on Claude Opus 4.8, Opus 4.7, Opus 4.6, Sonnet 4.6, Opus 4.5 or Haiku 4.5.